# Two headers, two access paths: `request-id` and `retry-after` in Java

Response headers from the Claude API carry details that a parsed `Message` does not show directly. The Anthropic Java SDK offers one route to the `request-id` header through raw responses, and another route to the headers of an error response through an exception.

**The request ID.** The `request-id` header identifies a request, and Anthropic asks for this ID when you report a request. Adding `withRawResponse()` ahead of the method call produces a raw response, an `HttpResponseFor<Message>` from `com.anthropic.core.http`. Its `requestId()` method yields an `Optional<String>`.

**Headers of an error response.** When a request fails, the SDK throws an unchecked subclass of `AnthropicException`. Failures include both a lost connection and an error response from the API. The exceptions for error responses share a narrower parent, `AnthropicServiceException`, and that class has the `headers()` method.

```java
// Route 1: raw response
HttpResponseFor<Message> raw = client.messages().withRawResponse().create(params);
Optional<String> requestId = raw.requestId();

// Route 2: error response
try {
    client.messages().create(params);
} catch (AnthropicServiceException e) {
    System.out.println(e.headers().values("retry-after"));
}
```

In this code, `client` is an `AnthropicClient` and `params` is a `MessageCreateParams`.

| | `request-id` | `retry-after` |
|---|---|---|
| Object to hold | `HttpResponseFor<Message>` | `AnthropicServiceException` |
| Call | `requestId()` | `headers().values("retry-after")` |
| Result | `Optional<String>` | A list of the header's values |

Neither call returns a bare string. Unwrap the `Optional` before pasting an ID into a report, and treat the `retry-after` result as a list.